**Fixing a wrong entry on a filled PDF form**

A wrong value in a filled PDF form can be changed by hand, because any field can be edited or cleared in the viewer, and fields can also be dragged there. A user who prefers to delegate can give Claude the new values and have it repeat the `fill_form` action, which enters values into fields. Both routes are described under easy correction and the notes of the `/pdf-viewer:fill-form` command, in the PDF Viewer plugin of anthropics/knowledge-work-plugins.